**Will a 650,000-word archive of meeting transcripts fit into one Claude Haiku 5.5 request?** *I figured a 1M token window was plenty.*

Probably not. The context window of Claude Haiku 5.5 is 1M tokens, but on the current tokenizer, introduced with Claude Opus 4.7, that holds roughly 555k words, or about 2.5M Unicode characters. Your archive is about 95,000 words beyond that estimate.

Your intuition matches older models. Those that predate this tokenizer fit about 750k words in 1M tokens, which would have covered 650,000 words. For Claude Haiku 5.5, plan around the 555k-word figure, remembering that it is an approximation, and split the archive across requests.